**`builtinToolPolicy` and commands with no verdict**

The `builtinToolPolicy` key decides what happens when a shell command gets no verdict from the inference provider's Manual mode review in the Claude tab of Claude Desktop 19.39161.1 or later, as on Amazon Bedrock Mantle. By default the command runs, but Claude can refuse it if the request's content prevented the review, for example because the request was too long. With `Bash` set to `"ask"`, Claude asks the user first.